**Claude's question answering and text analysis capabilities**

Question answering and text analysis were identified as Claude's key enablers for building interactive systems and personalizing user experiences in the Claude Cookbook guide "Retrieval augmented generation", published July 2, 2024 in the period of the Claude 3 models. Text analysis here included sentiment analysis and understanding preferences. Multimodal input and tool use were acknowledged as real Claude capabilities, but they were not the ones highlighted for these two purposes.